**Q: I've built small Claude Code plugins before and now want one that uses everything available. What does the complete layout contain, and what is each part for?**

Anthropic's plugin-structure skill (plugin-dev plugin, claude-plugins-official repository) calls this the full-featured plugin pattern, a complete plugin with all component types. At the plugin root you have:

- `.claude-plugin/plugin.json`: the manifest
- `commands/`: user-facing commands
- `agents/`: specialized subagents
- `skills/`: auto-activating skills
- `hooks/`: event handlers, containing `hooks.json` and a `scripts/` folder
- `.mcp.json`: external integrations, defined as MCP servers
- `scripts/`: shared utilities

The pattern has two `scripts/` folders. The one under `hooks/` holds hook scripts, while the top-level one holds utilities shared across the plugin.